**Q: I thought UI state in the email agent demo could only be touched from inside actions and listeners. Can I really not fetch or clear one state over plain HTTP?**

You can. Besides the `context.uiState` calls available to actions and listeners, the email agent demo in anthropics/claude-agent-sdk-demos exposes three HTTP endpoints for a single UI state (a persistent data object that custom components display). All three share one path and differ by method:

```
GET    /api/ui-state/:stateId   fetch the UI state
PUT    /api/ui-state/:stateId   update the UI state
DELETE /api/ui-state/:stateId   delete the UI state
```

Replace `:stateId` with the ID of the state you want. For a state with the ID `my_state`, `GET /api/ui-state/my_state` fetches it and `DELETE /api/ui-state/my_state` removes it. The path segment is singular, `ui-state`; the plural `GET /api/ui-states` is a separate endpoint that lists all states.